When you describe to an end customer what zero data retention (ZDR) includes, state its boundary accurately. On the Claude models covered by your company's terms, an eligible end customer's requests get ZDR and an ineligible customer's requests get standard retention. One related item isn't covered by ZDR even for an eligible customer: the user profile itself.